Hana, a platform engineer at a game studio, is writing a change request. Her team runs Claude Desktop on a third-party (3P) deployment that reaches Bedrock through a base URL. She wants MCP tool definitions to load only when needed, and her draft describes the edit as touching tool loading and nothing else.

That description is too narrow. The key she plans to set, `toolSearchEnabled` (boolean, since Claude Desktop 1.21459.0), controls tool search, the feature that loads MCP tool definitions on demand to save context. In her setup it has a second effect. When a base URL is set on Vertex AI, Bedrock or Bedrock Mantle, the key also switches Claude Code's other betas. The same is true on Foundry.

Hana should therefore list Claude Code's other betas as affected, whether she changes the key to `true` or to `false`.